**Q: After installing an MCP tunnel, can I remove the egress rule to Anthropic's API? And which ports does the proxy want?**

Keep the rule if you will rotate tokens. In an MCP tunnel on Claude Platform (research preview), the setup component connects out to `api.anthropic.com` on port 443 over TCP in two phases: provisioning and token rotation. Removing that access after install would leave it unavailable when rotation comes.

The proxy, Anthropic's routing component that runs in your network, has no fixed port in the requirements. At runtime it must reach your upstream Model Context Protocol (MCP) servers on whatever ports and protocols you configured for them. cloudflared, the tunnel's connector, has its own separate egress requirement on port 7844.